Priya maintains a set of internal plugins for her data team and has been editing the catalog file by hand all afternoon. She plans to push it tonight and let colleagues report whatever breaks.

Her catalog is a Claude Code plugin marketplace: a directory with a `.claude-plugin/marketplace.json` file that lists plugins and where to fetch each one. Two local checks should come before she shares it. After every edit, she runs the validator in her shell:

```bash
claude plugin validate ./my-marketplace
```

Before sharing, she also adds the marketplace on her own machine and installs from it. Both steps are needed because validation and installation catch different problems. The validator finds mistakes such as broken JSON or a missing required field, while a wrong GitHub `repo` in a plugin entry only appears when Claude Code fetches that plugin at install.